**Where do I put the login for an MCP server? The agent definition has no field for it in my PHP code.**

In Claude Managed Agents (beta), the credentials go in a vault, which is a store of credentials for MCP servers. The agent declares the server's name and URL with no auth, and each session attaches the vaults holding credentials for those URLs through `vaultIDs`. With PHP SDK 1.0.0 or later:

```php
use Anthropic\Beta\Agents\BetaManagedAgentsMCPToolsetParams;
use Anthropic\Beta\Agents\BetaManagedAgentsURLMCPServerParams;

$agent = $client->beta->agents->create(
    name: 'GitHub Assistant',
    model: 'claude-opus-5-6',
    mcpServers: [
        BetaManagedAgentsURLMCPServerParams::with(
            name: 'github',
            url: 'https://api.githubcopilot.com/mcp/',
        ),
    ],
    tools: [BetaManagedAgentsMCPToolsetParams::with(mcpServerName: 'github')],
);

$session = $client->beta->sessions->create(
    agent: $agent->id,
    environmentID: $environment->id,
    asyncTools: ['type' => 'enabled'],
    vaultIDs: [$vault->id],
);
```